**Rate limits apply per call in programmatic tool calling**

Rate limits on the Claude API treat programmatic tool calls and regular tool calls alike. A programmatic call is one issued by code that Claude runs in the code execution container, available with tool version `code_execution_20260120` or later. Every such call is counted individually, so a single code execution that invokes a tool many times contributes each invocation toward the limits rather than one combined entry.